Amara joined a fintech team this week and expected someone to send her a key for the company's LLM gateway. Her lead tells her there are no keys, just her normal work login. She codes in a terminal, and the teammate beside her uses VS Code.

Their administrator has deployed Claude Code's company-account sign-in, which needs v2.1.347 or later. Developers sign in on each computer they use.

In the terminal, Amara runs `claude`. If the sign-in screen doesn't open by itself, she runs `/login`. She presses Enter, a page opens in her browser, and she signs in there with her company account.

Her teammate starts by sending a message in VS Code, which opens a sign-in screen. On it he clicks **Cloud gateway** and then **Sign in**.